# Availability and data handling of self-hosted sandboxes

Claude Managed Agents can run an agent's tools in a self-hosted sandbox, meaning infrastructure the developer controls instead of an Anthropic-managed cloud sandbox. Before adopting the feature, a developer needs to know its release status, its platforms, and its data handling terms.

## Release status

No model has self-hosted sandboxes outside beta: the status is beta on every model. Three platforms offer the feature, each in beta:

| Platform | Status |
| --- | --- |
| Claude API | Beta |
| Claude Platform on AWS | Beta |
| Claude Models on Google Cloud (Anthropic managed) | Beta |

Beta headers give access to experimental features before they join the standard API. The one required for self-hosted sandboxes is `managed-agents-2026-04-01`.

## Data handling

Zero data retention (ZDR) does not cover self-hosted sandboxes. A single exception exists, for self-hosted Managed Agents under Legacy ZDR. A session is a stateful resource, and its transcript stays stored until you delete it.

HIPAA eligibility is also absent. That status is shared by every sub-feature of Managed Agents, so switching from a cloud sandbox to a self-hosted one does not change it.

Both statuses apply to three endpoints:

- `/v1/agents`
- `/v1/sessions`
- `/v1/environments`

These terms sit alongside how data moves in a self-hosted session. Tools run on your hosts, but their inputs and outputs still travel to Managed Agents on Anthropic's side so that the model can read the results and choose its next step.